The `effort` parameter on Claude Haiku 5.5 runs from `low` through `max`, and requests that leave it unset get `medium`. Effort also governs whether thinking can be switched off. Adaptive thinking is the only thinking mode that this model offers, and it is active by default. The setting `thinking: {type: "disabled"}` is accepted when effort is `high` or below, and it is not accepted at a level above `high`.